**Building a shipment parser in PHP with Claude. I'd like the destination as its own object inside the result, and the courier note isn't always there. What do the property types need to look like?**

Both needs are expressed through types in the Claude PHP SDK's structured outputs models. For the destination, write a second class that implements `StructuredOutputModel` and use it as the property's type. The SDK turns that property into a nested object. For the note, prefix the type with `?`. A nullable type marks the field optional, while any property that can't be null is listed as required.

```php
use Anthropic\Lib\Concerns\StructuredOutputModelTrait;
use Anthropic\Lib\Contracts\StructuredOutputModel;

class Destination implements StructuredOutputModel
{
    use StructuredOutputModelTrait;

    public string $city;
}

class Shipment implements StructuredOutputModel
{
    use StructuredOutputModelTrait;

    public Destination $destination; // nested object, required
    public ?string $courierNote;     // optional
}
```